To have the Claude API return output that follows a JSON schema held as a plain dict, a beta `create()` call in the `anthropic` Python SDK 1.x nests that dict one level deeper than 0.x code did. What used to be the whole value of `output_format` becomes the `format` entry of `output_config`. If the call already passes an `output_config`, for example to set `effort`, merge `format` into it.

```python
# Order is a Pydantic model
client.beta.messages.create(
    ...,
    output_config={"format": {"type": "json_schema", "schema": Order.model_json_schema()}},
)
```